Nadia handles cloud costs for an online language school and sees that the bucket holding its agent's chat history only ever grows. She assumed old conversations would be cleaned up, as the local copies on the servers are.

The school uses the S3 reference `SessionStore` adapter from the Claude Agent SDK for Python, and that adapter never deletes objects on its own. It implements `delete()`, which removes all part files for a session, but the method is called only when the application invokes `delete_session_via_store()` from the SDK.

For automatic expiry, Nadia configures an S3 lifecycle policy on the bucket/prefix. The cleanup she noticed locally is a separate mechanism: transcripts on disk under `CLAUDE_CONFIG_DIR` are swept independently by the CLI's `cleanupPeriodDays` setting, which doesn't stand in for a retention rule on the bucket.